A gateway that stops at 200K calls for running `/autocompact 200k` in Claude Code, following a change made in version 2.1.285. With that release, sessions routed through a custom base URL take the 1M context window for the models that offer it, which are Fable, Sonnet 5+ and Opus 4.7+. The change concerns sessions that set a custom `ANTHROPIC_BASE_URL`.